**Trailing slashes, underscores and accented letters in hostnames**

Three kinds of characters often raise doubts when hosts are listed for an agent's `web_search` or `web_fetch` tool. One trailing slash is harmless, because Claude Managed Agents (beta header `managed-agents-2026-04-01`) ignores it in `example.com/`. Underscores are permitted, along with ASCII letters, digits, hyphens and dots. Accented or other non-ASCII letters are refused, and the Punycode spelling that uses `xn--` replaces them. Whatever its characters, the value must be a registrable domain name or a subdomain of one to be accepted in `allowed_domains` or `blocked_domains`.